`app.callServerTool()` calls a tool on an MCP app widget's own MCP server directly, bypassing Claude, and returns the tool result. Anthropic's `build-mcp-app` skill (in the `mcp-server-dev` plugin) names it as the fix when `fetch()` to your API fails from inside the widget, which happens because cross-origin requests are blocked in the iframe. The request is routed through a server tool instead:

```js
const result = await app.callServerTool({
  name: "fetch_order_details",
  arguments: { orderId: "1234" },
});
```